After a huge desktop transcript was refused as too large, a developer at a shipping-software company halved the page size, then halved it again, with no dependable result. The HTTP client also gives up after 30 seconds.

The refusal is the Compliance API's 400 `invalid_request_error` with `error.details.error_code` equal to `transcript_page_read_limit_exceeded`. It comes from `GET /v1/compliance/apps/sessions/local/{session_id}/messages`, which reads sessions that run on users' machines. Lowering `limit` is not a reliable way to avoid it.

When the failed request used `order=desc`, the recovery is an oldest-first pass: restart without `page` and without `order` (or with `order=asc`), then follow `next_page` until it is `null`. For that pass, the client's request timeout should be at least 5 minutes, or 300 seconds, so the 30-second setting has to be raised. Should an oldest-first request hit the same error, it must not be retried.